Two colleagues at a consulting firm want different things from the same document store. Marcus wants to load a few reports and search them this afternoon without writing code. Elena wants a reusable program that retrieves passages and feeds them to a language model.

The GoodMem plugin for Claude supports both through its two usage modes. In the first, Marcus performs GoodMem operations directly through natural language, and Claude invokes the underlying MCP tools to create embedders, manage memory spaces, store documents and run semantic searches. In the second, Elena asks Claude to generate Python scripts using the GoodMem SDK, for building complete RAG pipelines and retrieval applications. RAG stands for retrieval-augmented generation, the pattern she described. Marcus might type "Search my memories for authentication error handling", while Elena might type "Write a Python RAG pipeline using the GoodMem SDK".